**Claude in Chrome and Claude for Microsoft 365: covered by our existing hook, or separate setup?**

Covered by the one you have. A single inference hook, the mechanism that sends governed requests to your AI security server for an allow or deny verdict, governs conversations across all Claude products in a Claude Enterprise organization. That includes, but isn't limited to, claude.ai, Cowork, Claude Code, Claude for Microsoft 365, Claude Tag and Claude in Chrome. It holds on the web, in desktop or mobile apps, in the CLI and in Slack.

File checks, which are in beta, are narrower: they cover only some uploads on claude.ai.